The ongoing stage of Claude Cowork launch communications continues after the first week of an organization's rollout. It includes regular tips and feature spotlights, for example on new plugins, scheduled task patterns and Chrome workflows. Leadership receives monthly usage updates built on the success metrics defined for the rollout, which ask whether people are using Claude Cowork, how deeply, and whether it is paying off. Quarterly reviews assess adoption progress and recalibrate targets.